Chatting with an agent on a self-hosted Claude Managed Agents server requires a session and that session's ID. Once the shell variable `AGENT_ID` holds your agent's ID and `ENVIRONMENT_ID` holds the environment's ID, one line of the `ant` CLI both opens the session and stores its ID in `SESSION_ID`. The command is `ant beta:sessions create`:

```bash
SESSION_ID=$(ant beta:sessions create --agent "$AGENT_ID" \
  --environment-id "$ENVIRONMENT_ID" --transform id --raw-output)
```